**Q: What should I have ready before running `/ip-legal:infringement-triage`?**

Prepare answers to four intake questions, which apply to every mode of this skill in Anthropic's claude-for-legal repository. Claude is told to wait for your reply before walking any factors.

1. **Posture:** are you the potentially senior party, whose IP is being taken, or the potentially accused party?
2. **Jurisdiction:** which country, circuit or court? US federal is the default if you don't specify, and Claude flags it if foreign law may apply.
3. **Timing:** is a statute of limitations or laches clock running?
4. **Exhibits:** what evidence or documents do you hold? Examples include a screenshot, a URL, a packaging photo, a code excerpt or an ex-employee contract.